An incident response lead knew exactly what tool his team lacked on the CrowdStrike Falcon platform, but he did not want to assemble the project skeleton, connect an outside API and define data structures by hand. He could explain the app in a paragraph and wanted to start from there.

The CrowdStrike Falcon Foundry plugin for Claude works from that kind of paragraph. It builds Falcon Foundry apps from a natural language prompt. He writes what the app should do, and Claude scaffolds the entire app with the Foundry CLI, the command-line tool for Foundry. Where the app talks to another service, Claude imports that service's OpenAPI spec, a description of its API, to create the integration. For the app's data, Claude models the collection schemas.